**Troubleshooting: four TRES Finance results that look wrong but are expected**

The tres-report-advisor skill in the TRES Finance plugin for Claude Code records several report limits that can be mistaken for faults.

*"The quantity in Cost Basis Stack does not match the Assets UI."*
According to the skill, such a difference is expected. Cost Basis Stack presents lot-level inventory, the individual tax lots, rather than the current wallet balance. For the current balance, rely on Asset Balances (`RAW_BALANCES`), which is the source of truth.

*"My Rollup Breakdown is empty, or it repeats the Transaction Ledger."*
Either outcome occurs when the organization does not aggregate transactions. Rollup Breakdown matters only where rollup (aggregation) rules are in use.

*"Asset Fiat Values gave me prices for just one day."*
Each export of this pricing report spans a single 24-hour period. Pricing for multiple days requires generating multiple exports.

*"I cannot get a past date from Asset Balances V2."*
Asset Balances V2, the cleaner layout of current balances meant for sharing, does not support Time Capsule, the feature that reconstructs balances at a past date. Two other reports handle historical lookups. Asset Balances with Time Capsule gives reconstructed balances, and Asset Balances - Archives gives commit-based ones, taken from a snapshot of data collected at that time.